**Per-role connector permissions in Claude Enterprise: what are they for?**

Anthropic gives two purposes in its Claude changelog entry "Control connector access with custom roles," which is aimed at IT and admins on Enterprise accounts. The first is a targeted rollout, in which an organization gives a connector to the team that needs it. The second is a limit on scope, in which the connector is restricted to the tools that the admins are comfortable with. In Anthropic's words: "You can now roll out a connector to the team that needs it, and limit it to the tools you're comfortable with." Both rest on custom roles, since Enterprise admins decide which connectors, and which tools on each connector, every custom role can use.